What data a Claude connector can reach, how it is scoped and who gets access are not decided by Anthropic when an identity provider issues the authorization. The provider's policies and the connected service's permissions govern those matters, while Claude only relays the authorization. The connector and the identity provider are both third-party services with their own terms. This arrangement describes IdP-managed auth, an option of Enterprise-managed auth for Team and Enterprise plans.